# Timeline: One Run of the Zoom Video SDK Linux Example Bot

This timeline follows `main.cpp` in the Zoom plugin's Video SDK Linux session-join example, found in anthropics/knowledge-work-plugins.

**Before the SDK starts.** The bot reads `<session_name> <user_name> <jwt_token> [session_password]` from the command line. With `argc < 4` it prints usage and returns 1. A missing password becomes an empty string. One handler is then registered for both `SIGINT` and `SIGTERM`.

**Step 1, create.** `CreateZoomVideoSDKObj()` produces the SDK object.

**Step 2, initialize.** `initialize(init_params)` returns a `ZoomVideoSDKErrors` value. Anything other than `ZoomVideoSDKErrors_Success` leads to `DestroyZoomVideoSDKObj()` and an exit.

**Step 3, listen.** `addListener(delegate)` registers the delegate, the object whose callbacks receive SDK events.

**Step 4, configure.** A `ZoomVideoSDKSessionContext` is filled in with the session details.

**Step 5, join.** `joinSession(session_context)` returns an `IZoomVideoSDKSession*`. If it is null, the program calls `cleanup()`, then `DestroyZoomVideoSDKObj()`, deletes the delegate and returns 1.

**Step 6, run.** The GLib main loop runs until something quits it. Pressing Ctrl+C triggers the signal handler, which calls `delegate->stop()` and `g_main_loop_quit(g_loop)`, so control moves on to an orderly cleanup.

**Step 7, clean up.** When `isInSession()` is true, the bot calls `leaveSession(false)` and waits 500 milliseconds for the leave to complete. It finishes with `cleanup()`, `DestroyZoomVideoSDKObj()` and deletion of the delegate.